`client.beta.files` is the Python SDK namespace that carries files both into and out of Claude Managed Agents (beta) sessions. Inbound, `upload` sends an input file, which a session then mounts through its `resources` parameter. Outbound, `list` with `scope_id=session.id` finds the session's files, and `download` fetches those the agent wrote to `/mnt/session/outputs/`.

```python
# Inbound
with open("data.csv", "rb") as f:
    file = client.beta.files.upload(file=f)

# Outbound
files = client.beta.files.list(
    scope_id=session.id,
    betas=["managed-agents-2026-04-01"],
)
for entry in files.data:
    if entry.downloadable:
        content = client.beta.files.download(entry.id)
```